Someone using Claude in the PowerPoint web app and someone using it in Google Slides both produce sessions that the Compliance API files as local, not remote. A Claude Enterprise reviewer tells them apart by the product identifier `product_surface`: `office_agents/powerpoint` versus `office_agents/google_slides`. The other Claude for Microsoft 365 values are `office_agents/excel`, `office_agents/word` and `office_agents/outlook`. The remaining Google add-in values, whose coverage is in beta like that of Slides, are `office_agents/google_docs` and `office_agents/google_sheets`.